**A retry wrapper that duplicates the server's work**

A camping-gear rental company has many agents summarize damage reports, one per store. The developer plans a wrapper that restarts any helper that crashes and treats a finished job as a complete one.

Workflow runs in Claude Managed Agents (beta) handle a failed agent in two stages. A workflow is the program that the session's agent writes to run many agents. On a first failure, the server usually runs that agent once more, on a new thread, while the run's other agents keep working. On a second failure, the program can handle it or let it end the run.

The plan's second assumption is the risky one. When the program handles a failure, the run can still end `completed`. The developer should tell the agent that the session runs to report what failed, so that a missing store is named.